**I traded my GitHub Actions token for an Anthropic one and got back a string beginning `sk-ant-oat01-` plus a number. Is that the right result, and is the number a timestamp?**

That is what success looks like. Workload Identity Federation (WIF) exchanges an identity token, such as the OIDC token GitHub issues to a workflow run, for a short-lived Anthropic access token. A successful exchange returns two values worth checking. The `access_token` starts with `sk-ant-oat01-`, and your job calls the Claude API with it. The `expires_in` value is expressed in seconds, so read it as a duration and not as a timestamp. Had the exchange been denied, you would have received a `401` `authentication_error` with the message `Authentication failed`.